Identity, state, timing and configuration each have fields in the sample entry returned when listing dreams with the Claude API. Identity is covered by `id`, `session_id` and `type: "dream"`; state by `status`, such as `pending`, and `error` (`message`, `type`); timing by `created_at`, `ended_at` and `archived_at`. The rest are `inputs`, `outputs`, `instructions`, `model` (`id`, `speed`), `output_behavior` and `usage`. This is the dream object in the example response of the beta List Dreams endpoint, `GET /v1/dreams`.